Adaeze calls AWS over raw HTTP from an internal scheduling service and wants a typed record for the reply she gets after editing a stored note. She needs the exact field names.

A 200 response from the beta Update a Memory endpoint on Amazon Bedrock describes the memory, a text document in a memory store, with ten fields: `id`, `content_sha256`, `content_size_bytes`, `created_at`, `memory_store_id`, `memory_version_id`, `path`, `type`, `updated_at` and `content`. The value of `type` is `"memory"`. With placeholder values, the body looks like this:

```json
{
  "id": "id",
  "content_sha256": "content_sha256",
  "content_size_bytes": 0,
  "created_at": "2019-12-27T18:11:19.117Z",
  "memory_store_id": "memory_store_id",
  "memory_version_id": "memory_version_id",
  "path": "path",
  "type": "memory",
  "updated_at": "2019-12-27T18:11:19.117Z",
  "content": "content"
}
```

Her record should allow `content` to be null, since that is its value under `view=basic`, the default for updates.